**Two things bug me: flipping between windows, and throwing Claude off task when I ask something minor. Does the Claude Desktop Code tab help with either?**

It addresses both. For the window juggling, a session in the Code tab lets you arrange panes side by side. The chat, diff, browser, terminal, and file editor can each be placed that way, so you might keep the diff next to the terminal while you read the chat.

For the small questions, ask a side question. It draws on the session's context, so Claude can use what you've been working on, but it doesn't derail the session.